**Seeing startup hook activity live (TypeScript Agent SDK)**

An app doesn't need to wait for a `SessionStart` or `Setup` hook to finish before showing its activity, because Claude Code streams hook events as they happen (except on v2.1.169 through v2.1.203). One condition applies to sessions begun with `startup()`: the events show up only after the app calls `.query()` and iterates what it returns. The messages involved are the TypeScript Agent SDK's `SDKHookStartedMessage`, `SDKHookProgressMessage` and `SDKHookResponseMessage`.